A procurement analyst reads in a contract write-up that "renewal resets to list price" and starts budgeting for an increase on every subscription. The actual clause is narrower than those five words suggest.

This is the error targeted by the quoting rule in the stakeholder-summary skill, part of the commercial-legal plugin in Anthropic's claude-for-legal repository. Whenever a contract clause is quoted, whether in the summary, the paragraph on the catch or the checklist, the skill requires the full conditional sentence and forbids a truncated version.

Its example clause reads: "Except as expressly provided in the Order Form, renewal of promotional or one-time priced subscriptions resets to list price". Cutting that to "renewal resets to list price" changes the meaning, because the truncation drops the condition and misrepresents what the term does.